**Placing system text or tool changes inside a conversation**

When system text, a tool addition or a tool removal needs to sit among the conversation's messages, the beta Messages API lets you put it directly in the `messages` array, alongside the `user` and `assistant` entries. The entry to use is a message with `role: "system"` (`BetaSystemMessageParam`). Supply a string for simple text, or an array mixing text blocks, tool addition blocks and tool removal blocks; `content` may also be absent, provided the message has `output_config` fields.

```json
{"role": "system", "content": "Keep replies under three sentences."}
```